Kenji joined the on-call rotation at a travel booking company on Monday. Before his first shift, he wants to know whether the assistant in the incident channel can actually see the logs and dashboards, and the person who configured it is on vacation.

He doesn't need that person, or any admin. Claude Tag, which is @Claude living in Slack channels, offers two ways to check what it can reach. The first is to ask in the channel:

```
@Claude what can you access from this channel?
```

The second is to click **Configure** in the footer of any Claude reply. Both routes appear in TAG-SETUP.md, a guide in Anthropic's On-Call Kit, under the things a team member can do alone. Kenji should check from the incident channel itself, because Claude Tag's access is decided by the channel.